Teaching minors how to use a product safely and responsibly counts as a safety measure in its own right for products built on Anthropic's API(s). An organization that lets minors interact directly with such a product may do this by providing educational resources and guidance, which Anthropic's Guidelines for Organizations Serving Minors name as one example of an additional technical measure.